**Q: I'm writing the perimeter ingress rule for Claude's EFS bucket. What goes in identity, source and service?**

When a VPC Service Controls perimeter applies to customer-owned storage for Enterprise Frontier Safeguards (EFS, in beta) on Google Cloud, the ingress rule has to admit the following:

- **Identities:** Anthropic's accounts, the `anthropic-efs-*` service accounts at `anthropic-storage-us.iam.gserviceaccount.com`.
- **Source:** any source.
- **Service:** `storage.googleapis.com`.

Two other controls deserve a look at the same time. If you use IP filtering, it must not reach Anthropic's accounts, and the same holds for any IAM deny policy. Both are separate from the perimeter, so an ingress rule alone doesn't settle them.